**Q: So we approved a connector a while back, then changed our minds, and I tried denying the request through the Claude platform API. I got a 400 with `connector_request_approved`. What's going on?**

In the beta Connector Requests API, `connector_request_approved` means that the Connector Request is already approved and no member is waiting on it, so it cannot be denied. The error comes with HTTP status 400, and its details have the type `BetaConnectorRequestApprovedErrorDetails`, which carries:

```
error_code: "connector_request_approved"
```

Both conditions are part of the error's meaning: the request is approved, and nobody is waiting. If members should not be able to ask for the directory connector again, set a Connector Request Block.